A junior developer on a fitness app has a file of test athletes and a draft prompt for Claude. For each athlete she copies the values into the text by hand and sends it, and she wants the test harness to do that for her.

In the Python evaluation pipeline of Claude Academy's "Claude with Amazon Bedrock" course, the `run_prompt` function does this job. It receives a test case's inputs as `prompt_inputs` and should return the model's response:

```python
def run_prompt(prompt_inputs):
    prompt = f"""
    What should this person eat?

    - Height: {prompt_inputs["height"]}
    - Weight: {prompt_inputs["weight"]}
    - Goal: {prompt_inputs["goal"]}
    - Dietary restrictions: {prompt_inputs["restrictions"]}
    """

    messages = []
    add_user_message(messages, prompt)
    return chat(messages)
```

The f-string fills in values such as `prompt_inputs["height"]`. The function then creates an empty `messages` list, adds the prompt with `add_user_message`, and returns the result of `chat(messages)`.